**Listing environments from a terminal with an API key**

With an API key stored in `$ANTHROPIC_API_KEY`, one command prints a page of environments from the Claude API:

```bash
curl https://api.anthropic.com/v1/environments \
    -H 'anthropic-version: 2026-10-21' \
    -H 'anthropic-beta: managed-agents-2026-04-01' \
    -H "Authorization: Bearer $ANTHROPIC_API_KEY"
```

The key follows the word `Bearer` in the `Authorization` header. The `anthropic-beta` line names the Managed Agents beta, and the `anthropic-version` line gives the API version. No request body or method flag appears, because the call is a GET. The beta method being invoked is List Environments.